shopify-conversion-funnel-diagnostics is one of the skills in the Shopify Sales & CRO Skills - Automations.app plugin, listed in the Claude marketplace. It diagnoses why a Shopify store is not converting, working from two inputs: the store's URL and aggregate funnel data. The skill finds the step that is losing sales, distinguishes tracking issues, and recommends a measured fix.